**Starting over, going back or trying another path in Claude Code**

Finished one task and ready for the next, with project memory intact? Claude Code handles that with `/clear`. Picking up a conversation from earlier is done through `/resume`. To explore another direction from the conversation you are currently in, branch it with `/branch`. If you want a copy of the current conversation placed in a new background session, the command is `/fork`.